**"Allow access to the MCP connector": three platforms, one feature**

**Allow access to the MCP connector** has two boundaries. The first is platform: this organization setting is available only on the Claude API, Claude Platform on AWS, and Claude Models on Google Cloud (Anthropic managed). The second is scope: it controls the MCP connector, the beta feature through which Claude reaches remote Model Context Protocol (MCP) servers without a separate client. An MCP client that a developer runs in their own application falls outside the setting and behaves the same whether it is on or off.